**Q: Can I discard the `toolUseId`? My code only needs the tool name and arguments to run the function.**

Keep it. You're right that `name` and `input` from the `toolUse` part tell you which function to run and with what arguments, but running the function isn't the end of the exchange. With Claude on Amazon Bedrock, your application then has to send the tool's output back to Claude as a ToolResult part in a user message, and the `toolUseId` is required at that step.

The `toolUseId` is the unique identifier Claude includes in its `toolUse` part, alongside `name` and `input`. Read all three fields when you extract the tool request, and hold on to the ID until you've sent the result.